**The /custom-theme list command in Theme Examples**

`/custom-theme list` is a command in Theme Examples, a Claude marketplace plugin that puts animated backdrops behind the chat in the Claude desktop app. Running it names the backdrops, of which there are thirty-eight:

```
/custom-theme list
```

A backdrop in Theme Examples is set at one of two scopes: one backdrop per project, or one backdrop per session.